Sofia is developing a Model Context Protocol (MCP) server for a museum's photo archive. Claude needs to know which folders it may search, and she is deciding how that information should reach it. She has assumed that a lookup call is the only route.

MCP roots, the files and folders on the local machine that a server is granted access to, can be provided to Claude in two ways. The first is through tools: Claude calls a tool such as `list_roots` to see which directories it can access. The second is to inject the roots directly into prompts, so that the approved directories appear in the text Claude receives. Sofia can choose either for her archive. Enforcement is a separate task, because the MCP SDK does not apply root restrictions automatically and her file tools must check paths themselves.